**An agent with its own identity**

To give a nightly catalog-cleanup agent access to an OAuth-protected MCP server, a museum's IT team made up a fake staff account and saved its token. Nobody owns the account, and the agent appears to be a person.

Claude Managed Agents (beta, header `managed-agents-2026-04-01`) has a credential type for an agent that acts in its own name. Vaults, which store credentials that sessions reference by ID, support three MCP types: `mcp_oauth`, `static_bearer` and `wag`. The last refers to workload authorization grants. With `wag`, the developer stores no token at all, and the agent calls the OAuth-protected server as itself instead of as a user. Like the other MCP types, a `wag` credential is keyed by the server's `mcp_server_url`. It has a setup procedure of its own, which the team follows in place of saving the fake account's token.